A team lead at a freight company has inherited an MCP server written in TypeScript, and he wants a short checklist for reviewing his colleagues' pull requests. The code already depends on v1 of `@modelcontextprotocol/sdk`.

The mcp-builder skill in Anthropic's anthropics/skills repository has a Node/TypeScript MCP server guide for such v1 projects, and it lists seven TypeScript best practices:

1. Enable strict mode in tsconfig.json.
2. Define clear interfaces for all data structures.
3. Avoid `any`; use proper types or `unknown`.
4. Validate external data at runtime with schemas from Zod, a runtime type validation library.
5. Write type guard functions for complex type checking.
6. Always use try-catch with proper error type checking.
7. Handle null safety with optional chaining (`?.`) and nullish coalescing (`??`).

He copies these seven items into the review template. New servers should follow the v2 guide instead.